**One model 404s on Claude Models on Google Cloud (Anthropic managed) while another responds normally. Will asking for `roles/claude.admin` or adding retries sort it out?**

Neither addresses the cause. On this platform, a 404 `not_found_error` for a model means that your Anthropic organization doesn't have access to that model. The remedy is to use another model, such as the one that is already responding.

Role problems are what you check for a 403: there the questions are whether `claude.googleapis.com` is enabled on the project and whether the caller has `roles/claude.user` or `roles/claude.admin`. The organization that matters for the 404 is the new one created during setup of this platform, which is separate from any other Anthropic organization your company has.